A user who links a ClickFunnels account to Claude does not share a password or an API key with Claude, and the connection is made via OAuth. That assurance is given by the Claude marketplace listing for the ClickFunnels connector, the integration that lets Claude view, create and update funnels, contacts, courses and store data.